**Q: My eval prompt is just "process this data". I figured short and generic keeps the Agent Skill test neutral. Any problem with that?**

Yes: a prompt like "process this data" is too vague to test anything useful. Test prompts for Agent Skills evals should carry realistic context, because real users mention file paths, column names and personal context when they ask for something.

Compare your prompt with this one, written for a skill called `csv-analyzer`:

> there's a csv in my downloads called customers.csv, some rows have missing emails — can you clean it up and tell me how many were missing?

It names a file, says where the file lives, describes the problem and asks for a specific result. Rewrite yours with that kind of detail.